**Q: We stored the setup token in our cluster for a Helm install of a Claude Enterprise MCP tunnel. What's the right order for cleaning it up, and will future upgrades break?**

Start by deleting the Secret that holds the token, using your install's name if it isn't `mcp-tunnel`:

```bash
kubectl -n mcp-tunnel delete secret tunnel-setup
```

That removes only the stored copy. The token itself remains valid, so ask an Owner to revoke it under **Setup tokens** on the tunnel's page.

Upgrades won't break. Later upgrades and syncs work without the Secret, so leave the install's `certificates.setupTokenSecret` value exactly as it is. Docker Compose installs skip the Secret and this command, though any setup token created for the tunnel still has to be revoked.